# How an AWS identity becomes an authorized call on Claude Platform on AWS

Anthropic operates Claude Platform on AWS, while AWS supplies authentication and access control. A request therefore passes several AWS checks before Anthropic serves it.

The first check is ordinary IAM. Administrators write standard IAM policies that grant or deny particular API actions on particular workspaces. One string, `aws-external-anthropic`, serves as both the SigV4 service name and the IAM action namespace, so every action has the form `aws-external-anthropic:<Action>`. Real-time inference, for example, is `aws-external-anthropic:CreateInference`.

A token exchange comes second. The gateway calls AWS STS (Security Token Service) as the calling principal, meaning the IAM identity behind the request. STS returns a JWT (JSON Web Token), which the gateway forwards to Anthropic. Because the STS call is made as the principal, that principal must hold two permissions outside the Anthropic namespace: `sts:GetWebIdentityToken` and `sts:TagGetWebIdentityToken`. This holds for SigV4 callers and API key callers alike. Lacking either one produces a 403 `permission_error` that names the denied action in its message, even if every needed `aws-external-anthropic` action is allowed.

Administrators already have both STS actions. So does any principal with the AWS managed policy `AnthropicFullAccess`, `AnthropicLimitedAccess` or `AnthropicReadOnlyAccess`. Authors of custom policies have to add the two actions by hand.

An account-level setting sits beneath all of this. Outbound web identity federation must be enabled, one time, in each AWS account that has never used Claude Platform on AWS, and it must be on before the first request. Until then, all requests end in a federation error. Amazon Bedrock has no such step, so teams migrating from Bedrock can miss it.